**How the report reads `results.jsonl`**

`results.jsonl` supplies the rows from which the `/claude-api hillclimb` report is computed, and each rebuild uses whatever rows the file holds. Appending more reps (repeated runs) to a variant's file and rebuilding therefore narrows that variant's interval, with no new round directory. The baseline's file should receive extra reps as well, so the comparison for the Claude-powered app stays fair. Once the runner has exited, the full report builder, whose path is relative to the skill's base directory, runs like this:

```bash
node shared/evals/report/build-report.mjs .claude/hillclimb/<flow>/
```